**Q: If a human overrides the agent in the MongoDB fraud review example for Claude Managed Agents, can I later see what the agent had recommended?**

Yes, in the audit trail. Each time the Claude Cookbook agent's `record_decision` tool runs, the Python handler inserts two documents into MongoDB Atlas: the decision goes into `transaction_decisions` and an audit event goes into `audit_events`. For an escalated case the event is `escalated_to_human`, with severity `warning`, and it holds both verdicts:

```python
event_data={"human_decision": decision, "recommended_decision": recommended_decision}
```

A case that was not escalated logs a `decision_stored` event instead. Both kinds of event carry the transaction ID and the `decision_id` of the stored decision.